**`CLAUDE_CODE_MAX_OUTPUT_TOKENS` (Claude Code environment variable)**

`CLAUDE_CODE_MAX_OUTPUT_TOKENS` sets the maximum number of output tokens for most requests that Claude Code makes. Both the default and the cap vary by model, and Claude Code lowers any value above a model's cap to that cap. When Claude Code can't resolve the model ID to a model it knows, the default is 32000 and the cap is 128000.

```bash
export CLAUDE_CODE_MAX_OUTPUT_TOKENS="64000"
claude
```